Two out of three seems good enough to a developer at a museum who is preparing a certificate for Claude's route to the collections database. The trust and hostname tests look right, but the last command stopped and asked for a passphrase.

That counts as a failure. A server certificate for an MCP tunnel in Claude Enterprise passes the OpenSSL 3 check only with all three results:

- **Trust:** `openssl verify` prints `tls.crt: OK`.
- **Hostnames:** the `subjectAltName` output shows each route's hostname, or the wildcard for the tunnel domain, as a `DNS:` entry.
- **Key:** comparing the public keys of `tls.crt` and `tls.key` prints `key matches` with no passphrase prompt.

When any result is missing, he compares both certificates, `ca.crt` and `tls.crt`, with the certificate requirements and issues a server certificate that passes.